A senior claims analyst has seen data projects go wrong because someone guessed which of several amount fields was the right one. He wants to check those choices before any conversion code exists.

The LOAD-CLAIMS guide of the fraud-detection skill in anthropics/healthcare builds that check in. In the mapping step, Claude writes this document:

```
~/.claude/data/healthcare/fraud-detection/ingest/<payer>/mapping.md
```

For every column of the skill's canonical schema, the file gives the source expression that fills it, or the entry `NULL — not present in source`. Claude shows it to the user and gets sign-off before writing the converter, and the guide calls this the design review. If the analyst's team keeps its data elsewhere, the parent directory `~/.claude/data/healthcare` can be overridden with `$CLAUDE_HEALTHCARE_DATA`.